A student wants to work on a chatbot from a library computer and finds a browser-based coding environment that asks for his Claude credentials. He has never heard of the company behind it, and his plan is to type the value into a config file.

Uploading a Claude API key to a third-party tool or platform, whether a web-based IDE, a cloud provider or a CI/CD platform, gives that tool's developer access to his Claude Console account. The first question is therefore whether he trusts the provider's reputation; if he does not, the provider should not get the key. If he does trust it, the key must be added as an encrypted secret. It never belongs directly in code or in configuration files, which rules out the config file he had in mind.